**My Claude Code plugin has been out for a while and I keep adding to it. What ought I to keep up to date as it changes?**

Five maintenance habits are recommended in the manifest reference of the plugin-structure skill, found in the plugin-dev plugin of Anthropic's claude-plugins-official repository. Bump the version when you make changes, following semantic versioning, the MAJOR.MINOR.PATCH scheme in which MAJOR marks breaking changes, MINOR marks backward-compatible new functionality and PATCH marks backward-compatible bug fixes. Update the keywords so they reflect new functionality. Keep the description current, so that it matches what the plugin can actually do. Maintain a changelog to track version history. Lastly, update the repository links so that the URLs stay current.